**I thought `citations` was the one optional thing on a search result. Someone's code has `cache_control` there too. Typo?**

It isn't a typo. A Claude API `search_result` block, which carries a piece of your retrieved content, has exactly two optional fields: `citations` and `cache_control`. The second is an object holding cache control settings, for example `{"type": "ephemeral"}`. It sits at the same level as the required fields:

```json
{
  "type": "search_result",
  "source": "https://docs.company.com/product-guide",
  "title": "Product Configuration Guide",
  "content": [{"type": "text", "text": "Go to Settings > Configuration."}],
  "citations": {"enabled": true},
  "cache_control": {"type": "ephemeral"}
}
```

Unlike `type`, `source`, `title` and `content`, neither optional field has to be present.